**`ModeAgent.set_mode()`**

`ModeAgent.set_mode()` turns multiagent fan-out mode on or off in the Claude API orchestration-mode example (Anthropic Python SDK, `claude-opus-5-6`). It only updates flags and makes no request. The resulting notice, a mid-conversation system message on models and platforms that support those, goes out with the next user turn. An exit notice is queued only if the mode was already announced. Re-enabling the mode before that turn clears the pending exit, and setting the current value again does nothing.

```python
def set_mode(self, mode_on: bool) -> None:
    if mode_on == self.mode_on:
        return
    if not mode_on:
        if self._mode_announced:
            self._exit_pending = True
    else:
        self._exit_pending = False
    self.mode_on = mode_on
```